A freelance developer has been hired to connect a client's booking tool to Zoom. She knows which API calls the tool has to make, but she doesn't know which permission each call needs.

The Zoom plugin in Anthropic's knowledge-work-plugins GitHub repository, at `partner-built/zoom-plugin`, includes a lookup file for this. Its OAuth skill contains `skills/oauth/references/granular-scopes.md`, a set of tables that map Zoom API endpoints to granular OAuth scopes, the permission strings listed for each endpoint. The file names Zoom's developer documentation as its origin: https://developers.zoom.us/docs/integrations/oauth-scopes-granular/.

She finds the product heading, such as Zoom Phone, then the group, such as Alerts, and reads across the row:

```
| [Add an alert setting] | `phone:write:alert_setting:admin` |
```

The left column is the endpoint, and the right column holds its granular scopes.